Investigating a failed build, Hamid reads a session transcript in which a tool's long log output stops abruptly, well before the error he needs. He tries setting the size cap to zero, assuming that zero means unlimited.

In the Claude Compliance API's local session messages endpoint, `0` is not a valid value for either size cap. `tool_use_input_max_bytes` truncates each tool-use input, and `tool_result_max_bytes` truncates each text item inside a tool result. Both default to 10000 bytes and cut on a code-point boundary, so no character is split.

Hamid should pass `-1`, which requests the server maximum of approximately 1 MiB:

```
GET /v1/compliance/apps/sessions/local/{local_session_id}/messages?tool_result_max_bytes=-1&tool_use_input_max_bytes=-1
```

A number above the server maximum gains nothing, because larger values are clamped to it. Output longer than approximately 1 MiB is still shortened.